**Fullscreen scrolling in Claude Code: any way to go back to the old code?**

Yes, on Claude Code v2.1.341 or later. The environment variable `CLAUDE_CODE_NEW_VIRTUAL_LIST` picks which code scrolls the conversation in fullscreen rendering, the research preview that reduces flicker and keeps memory flat in long conversations. With `0` you get the earlier code, and with `1` you get the rewritten code.

In Windows PowerShell, set it before launching:

```powershell
$env:CLAUDE_CODE_NEW_VIRTUAL_LIST = "0"
claude
```

On macOS, Linux or WSL, run `export CLAUDE_CODE_NEW_VIRTUAL_LIST=0` and then `claude`. Either assignment lasts for that terminal session only.